**Older wording of the missing-build error in the Claude Code VS Code extension**

A Claude Code VS Code extension whose bundle contains no program built for the computer says that the Claude Code program for this computer could not be found. Versions before v2.1.290 described that condition as an unsupported platform, with placeholders filled by the platform and architecture:

```text
Unsupported platform: <platform>-<arch>. No compatible Claude Code binary found.
```